**Decision log: how Juno chose and assigned its models**

Juno, an AI health assistant for people with chronic illness, made four decisions about models, as recorded in the Claude customer case study on the company. The case study identifies the Claude models by name (Opus, Sonnet, Haiku) and gives no version numbers.

**Decision 1: Which model do users find most useful?**
The founders ran a head-to-head usability test with 100 people living with chronic illness. Each participant asked a real health question, such as describing a symptom and asking what to do, and scored the usefulness of each model's answer. Of the models they tried, Claude Opus scored highest.

**Decision 2: Fine-tune or prompt?**
Early on, the team relied on a fine-tuned model. They found that prompting Claude, and moving to each newer release, beat what fine-tuning gave them. They switched to a system prompt and spent three to four months refining it to roughly 4,000 lines so that it performed consistently well for their users.

**Decision 3: One model or several?**
Juno runs on a mix. Everyday conversation and daily check-ins go to Claude Sonnet. Tool calls where accuracy matters most go to Claude Opus. Claude Haiku works underneath each conversation, reading the transcript, extracting symptoms and patterns, and scoring them on Juno's own severity scale.

**Decision 4: What handles a new user?**
Moving from Claude Sonnet to Claude Opus lifted first-conversation conversions by 3-4%, according to the case study. It also reports that next-day retention increased 10% across 4,000 users once Juno processed its onboarding flow through Claude's large context window.